Dynamic formulas such as `=COUNTIF()` and `=SUMIF()` make the totals in a spreadsheet update automatically. If Claude created a spreadsheet with hardcoded totals, meaning static numbers, the user can ask it to rebuild those sections with formulas. An example request reads:

```
The speaker count and session totals should use formulas like =COUNTIF() and =SUMIF(), not static numbers.
```

The totals then recalculate when entries are added or updated.